A TypeScript web app for building product landing pages streams Claude's generated HTML through a tool call. The developer put error handling around the final read of the stream, but a malformed payload still crashed the loop that updates the preview.

The cause is timing. With `eager_input_streaming`, the Claude API sends tool input unvalidated, and the TypeScript Claude SDK materializes it at `content_block_stop`, the event that ends the block. An unparseable-JSON error rejects whatever is being awaited at that moment. That is the `for await (const event of stream)` loop when the code iterates events, and otherwise `await stream.finalMessage()`.

One handler should cover iteration and final read together:

```ts
try {
  for await (const event of stream) {
    // update the preview
  }
  const message = await stream.finalMessage()
} catch (err) {
  // handle only the JSON parse error; rethrow typed API errors
}
```

Retries from that handler should be capped.